Everything the reviewer for a ski-lift ticketing system needs is in the codebase and the team's linter; the job never calls for browsing. The developer wants the standard tools, the linter and no web access. In Claude Managed Agents (beta header `managed-agents-2026-04-01`), one `tools` array in the `POST /v1/agents` body holds both the built-in `agent_toolset_20260401` and a custom tool. The toolset's `configs` list switches off `web_fetch` and `web_search`. Set `enabled` to true on either only when the job as described needs the web; general-purpose or open-ended jobs keep them off. The `auto` policy means a call can pause for approval.

```json
"tools": [
  {
    "type": "agent_toolset_20260401",
    "default_config": { "permission_policy": { "type": "auto" } },
    "configs": [
      { "name": "web_fetch", "enabled": false },
      { "name": "web_search", "enabled": false }
    ]
  },
  {
    "type": "custom",
    "name": "run_linter",
    "description": "Run the project linter on a file",
    "input_schema": {
      "type": "object",
      "properties": { "file_path": { "type": "string", "description": "Path to lint" } },
      "required": ["file_path"]
    },
    "permission_policy": { "type": "auto" }
  }
]
```